An IT administrator has been asked to connect an agent to the company's live ticketing system. The agent is only useful if it can act on real records, so she wants to limit what it can reach and to see afterwards what it did.

Anthropic lists trusted governance among the things included in Claude Managed Agents, its suite of APIs for cloud-hosted agents. Trusted governance gives agents access to real systems with three controls built in: scoped permissions, identity management and execution tracing. Scoped permissions speak to her wish to limit the agent's reach, and execution tracing speaks to her wish for a record of its run. Anthropic counts permissioning and tracing among the infrastructure that teams previously had to spend development cycles building themselves.